Your Anthropic account team is the first contact before accepting the Platform Zero Data Retention terms when you serve Claude on any cloud platform, because the team might need to set up access first. Its confirmation also matters afterward. Until it confirms that zero data retention (ZDR) is on for that platform, don't rely on ZDR there and don't move eligible customers' traffic to it. Amazon Bedrock can add one more step: you might have to opt in at AWS after you accept the terms.